Access to self-hosted Claude Managed Agents is requested from your Anthropic account team. The product runs on your own infrastructure, which may be a cloud account or an on-premise data center. Experience with Anthropic's hosted service is not a prerequisite. The working pattern is the one common to Claude Managed Agents: you define an agent, start a session, and exchange events with the agent as Claude works autonomously.